# Timeline of a trademark registration in the ip-legal portfolio skill

The portfolio skill in the `ip-legal` plugin of Anthropic's claude-for-legal repository applies the following trademark schedule. These are the skill's own rules, drawn from public requirements as of its build date, and it directs users to confirm any computed date with the registry before acting.

**US registration**

- **After 5 years of continuous use:** §15 Incontestability becomes available.
- **Between the 5th and 6th anniversary of registration:** a §8 Declaration of Use is due. For a Madrid designation, the filing is made under §71 instead.
- **At 10 years:** a combined §8/§9 renewal is due.
- **Every 10 years after that:** the combined §8/§9 renewal recurs.

A §8 or §9 filing has a 6-month grace period, which carries a surcharge. The underlying use of the mark has no grace period.

**Madrid International registration**

- **At 10 years:** the registration term ends and can be renewed at WIPO.
- **Country by country:** individual designated countries may impose local use or declaration requirements. The US §71 filing is the skill's example.

**EUIPO registration**

- **Every 10 years:** renewal is due, with a 6-month grace period and a surcharge.

**Looking ahead of the §8 window**

The skill's audit mode raises use-in-commerce questions about marks that are approaching their §8 filing:

```
/ip-legal:portfolio --audit
```

That command is a broader health check of the portfolio. Besides the use questions, it looks at deadline hygiene, registration gaps, owner inconsistencies, the expiration horizon and unwatched marks.